An old SPIRE signing key that nobody deletes from an Anthropic federation issuer's inline key set stays trusted with no end date. For that reason, maintaining inline keys for Claude API federation has two ordered steps: register the incoming key ahead of its first use by workloads, then remove the replaced key after all tokens signed with it expire. The work repeats at each rotation of SPIRE's JWT signing keys, which by default follows the CA's 24-hour schedule, the `ca_ttl` setting.